Some organizations read the Compliance API Activity Feed and call the Safety Cases API with no Admin API key or Compliance Access Key, because they don't create those keys. Authentication comes from the platform's credentials, and requests go to the platform's base URL. This applies to Claude Platform on AWS, which uses its base URL, and to Claude Models on Google Cloud (Anthropic managed), which uses its base URL without the workspace.